**Annotated listing: a non-streaming call that may wait more than 10 minutes (Anthropic Go SDK)**

This Go function sends a Messages request without streaming and allows for a slow answer. Each numbered comment has a note below.

```go
func slowCall(params anthropic.MessageNewParams) error {
	client := anthropic.NewClient(
		option.WithHTTPClient(&http.Client{}), // (1)
	)
	ctx, cancel := context.WithTimeout(context.Background(), 45*time.Minute) // (2)
	defer cancel()

	message, err := client.Messages.New(ctx, params,
		option.WithRequestTimeout(20*time.Minute), // (3)
	)
	if err != nil {
		return err
	}
	fmt.Printf("%+v\n", message.Content)
	return nil
}
```

**(1)** On every request to the Claude API, the SDK's default HTTP client gives up on an attempt after 10 minutes without response headers. The 20-minute timeout in (3) would not change that, so the function also supplies its own client. Waiting longer takes both pieces.

**(2)** The context bounds the whole call. An attempt is one try at the request, and a retry starts a new attempt without resetting the context's clock. All attempts therefore share these 45 minutes.

**(3)** `option.WithRequestTimeout()`, placed after the params, applies to each attempt separately. It has a second job here. When `MaxTokens` is large, the SDK can refuse a non-streaming call with `streaming is required for operations that may take longer than 10 minutes`. Any non-zero request timeout passed directly to the client or the request prevents that error, while the context timeout in (2) does not. The value has to be long enough for the response to arrive, and an idle connection can still drop during the wait.

The SDK's third timeout control, `option.WithStreamIdleTimeout()`, is absent because nothing streams here. It sets how long a started stream may go without data: 5 minutes by default, or no limit with `0`.